**Claude Managed Agents: five questions from a first week**

*Which resources do I need to learn first?*
Four: agents, sessions, environments and vaults. The high-level architecture of Claude Managed Agents is the way these four fit together. The product's documentation lives on platform.claude.com under `https://platform.claude.com/docs/en/managed-agents/`.

*Do all four appear in the smallest working program?*
No. The minimal end-to-end code path is agent -> environment -> session -> stream. You set up an agent, then an environment, then a session, and you finish by reading the session's stream of events. Vaults are part of the architecture but are not a step in that path. They come in when a session needs credentials, such as those for an MCP server.

*What can I do to an agent once it exists?*
The agent lifecycle has four operations: create, update, list-versions and archive. After creation you can update the agent, list its versions, and archive it.

*Is a session's lifecycle the same as an agent's?*
They are separate. An agent's lifecycle is a set of operations that you call. A session's lifecycle is a series of status transitions. Two of the session states are idle and terminated, and each has its own semantics, so application code should treat them as different cases.

*Can I continue a session that has stopped doing work?*
Resuming follows rules that belong to the session lifecycle. Read the session's status first, determine whether it is idle or terminated, and then apply the resume rules instead of assuming that every session can be picked up again.